**A paralegal's growing list of AI mistakes**

A paralegal keeps a spreadsheet of every odd answer an AI assistant has given her. It has passed eighty rows, and each new problem seems to need a row of its own. She wonders how long the list must grow before she can call herself competent.

Claude Academy's AI Capabilities and Limitations course points her in another direction. It teaches that fluent AI use does not come from memorizing every failure mode. What it asks for is a small, clear model of the machine, held in the user's head. When something goes wrong, she uses that model to recognize which kind of wrong she is facing, then picks a response that suits that kind. Her practical step is to stop asking whether an error is already on her list and start asking what type of error it is.